**Storing responses: a case for each reasoning block**

An application that saves Claude API responses and sorts their blocks by type would be incomplete if it expected a single kind of reasoning block. When thinking is active, meaning Claude reasons before it answers, a response may carry ordinary thinking blocks, and it may also carry a different type. That other type is named the redacted thinking block. Both kinds can be streamed and both can be sent back to the API, so storage code benefits from recognizing each one.